A sheet-music downloader built on `claude-sonnet-5-5` told a user, "I couldn't save to /srv/jobs/tmp/scores." The developer had assumed server directories would be scrubbed from whatever the browser code reported.

The browser toolset in the Claude Python and TypeScript SDKs (beta) does no such scrubbing. Local paths stay visible in four places: a driver member's error text, the line returned by an action such as `left_click`, a failed download's error, and a dismissed dialog's message. A `ToolError` raised from the URL policy, the file policy or the `confirm` approval callable also reaches Claude word for word.

The driver has to handle this itself. Inside each member, catch exceptions and raise `ToolError` (throw it in TypeScript) with text the developer wrote, such as "The download could not be saved." Messages in policies and `confirm` should likewise be written without local paths.